A Claude API telemetry destination (beta) created without any trace settings receives traces, and its exported OpenTelemetry spans are in `metadata_only` mode. An update can go back to that mode by sending `null` for the setting that controls span contents. The on/off switch for receiving traces is stricter: it starts as true and never accepts `null`. Both live in the `traces` object, as `content_mode` and `enabled` respectively.